**Why session data is still on a former developer's computer**

Transcripts in `~/.claude/projects/` and prompt history in `~/.claude/history.jsonl` can still be on a laptop after its user has left the Claude organization. Claude Code writes these files locally, and its retention sweep, the cleanup of old data after `cleanupPeriodDays`, runs only when someone starts Claude Code. A machine where nobody starts it keeps its data. The offboarding step that leaves these files untouched is the removal of the developer's seat or account, which deletes nothing on the computer. Administrators of HIPAA-ready Claude Enterprise organizations therefore have to clear the machine as a separate step.